When a design project closes, Luca's agency tidies up its Zoom Clips: freelancers are taken off shared clips and outdated feedback is cleared away. Luca wants to automate this, which means seeing who is on a clip, removing someone, reading the remarks and deleting some of them.

Four OAuth scopes (named permissions) cover the job, according to the granular scopes reference in the Zoom plugin from Anthropic's knowledge-work-plugins repository. Each also has an `:admin` variant.

```
clips:read:list_collaborator   get collaborators of a clip
clips:delete:collaborators     remove a collaborator from a clip
clips:read:list_comments       list clip comments
clips:delete:comment           delete a comment
```

Luca copies the names carefully because singular and plural forms differ. The collaborator read scope is singular while its delete scope is plural, and the comment scopes run the other way.